A data engineer named Tomás built a dashboard that replaces empty values with zero, and now it claims that nobody at his logistics company has changed a single file through Cowork. The field he reads is `cowork_metrics.file_edit_count` from List User Activity (`GET /v1/organizations/analytics/users`), which Claude Enterprise organizations call with an API key holding the `read:analytics` scope.

That field is the number of successful file-edit tool calls in Cowork sessions, covering the Edit, MultiEdit, Write and NotebookEdit tools together. While the file-edit metrics are not enabled for the organization, it comes back null, never 0:

```json
{ "cowork_metrics": { "file_edit_count": null } }
```

Tomás should drop his zero-fill rule for this field and keep null as its own state on the dashboard.